When a Claude Desktop gateway single sign-on setup uses the host `login.microsoftonline.us` where the standard Entra ID steps show `login.microsoftonline.com`, and its application registration lives at `https://entra.microsoft.us`, it follows the rules for a Microsoft Entra tenant in GCC High or DoD. Users of such a tenant authenticate to the LLM gateway in the system browser, because the OS identity broker is not the sign-in path for GCC High or DoD.